**When to discard a strict tool use response**

Some Claude API responses should be thrown away whole, with every tool call in them left unexecuted. This applies to a rare outcome of strict tool use (`strict: true`, which enforces a tool's `input_schema`) on models later than Claude 5.5: a call breaks its schema or names a client tool that the request didn't include, and the response stops because of it. Your code can recognize the case by the stop reason `schema_enforcement_failed`.